**`ant beta:worker` and the SDK helpers stop at Google Cloud**

`ant beta:worker` is the CLI's pre-built worker for `self_hosted` Claude Managed Agents (beta) environments, where a worker polls for work and runs tools on your infrastructure. It has no support for Claude Models on Google Cloud (Anthropic managed), and the same holds for the worker helpers in the Python, TypeScript and Go SDKs. The platform does allow self-hosted environments, provided that you write the worker and have it call the Environments Work endpoints directly. Sessions on those self-hosted environments cannot use memory stores.